Claude Sonnet 5 is priced at $2 USD per million input tokens and $10 USD per million output tokens in the benchmark costs that Anthropic reports in its Claude Platform guide to optimizing for cost and intelligence. At those rates, one output token from Claude Sonnet 5 counts five times as much as one input token when the guide's cost figures for that model are calculated.